An iCapital position may arrive without a fund name, strategy or vintage, even though Addepar supplies all three. Filling that gap by inference is not allowed. The details have to come from the advisor, a statement the advisor uploads, or a document held in the firm's document store. Both the description of the two platforms and the instruction to Claude come from `/alts-brief`, the skill for alternative-investments briefs in Anthropic's Claude for Financial Advisors plugin.